# Timeline of a Host's Breakout Room Setup in the Zoom Windows Meeting SDK

This sequence comes from the complete C++ workflow at the end of the breakout rooms example in the meeting-sdk skill of the partner-built Zoom plugin, published in the GitHub repository anthropics/knowledge-work-plugins. The example gives Zoom Windows Meeting SDK v6.7.2.26830 as the version it is based on. It divides the host's work into five steps spread over two handler functions, with a pause between them.

**When the Creator role arrives.** The Creator role, exposed as the `IBOCreator` interface, allows rooms to be created and configured. The handler `OnCreatorRoleReceived` covers the opening steps.

1. Breakout room options are configured.
2. The rooms are created with `IBOCreator::CreateBO`, for example `creator->CreateBO(L"Team Beta");`.

**The pause.** The third step contains no call at all, and in the code it is a comment:

```cpp
// Step 3: Wait for onCreateBOResponse callback...
```

3. The host waits for the `onCreateBOResponse` callback. Nothing else happens in `OnCreatorRoleReceived` after the rooms are requested.

**After the rooms are created.** A separate handler, `OnRoomsCreated`, takes over only once the wait is finished.

4. Users are assigned to rooms.
5. The rooms are started.

The boundary between the two handlers falls exactly at the callback. Configuration and creation come before `onCreateBOResponse`, and both user assignment and the start of the rooms come after it.